`shared_screen_with_speaker_view`, `shared_screen_with_gallery_view`, `active_speaker` and `gallery_view` are four view types among the multiple file types that a Zoom recordings response includes, according to the REST API recordings reference in the Zoom plugin of Anthropic's knowledge-work-plugins repository. The first is screen share plus speaker, and the second is screen share plus gallery. `active_speaker` holds the speaker view only, while `gallery_view` holds the gallery view only.